**Do I have to convert my CommonJS project to ES modules to use the Claude Agent SDK?**

*We have an established TypeScript codebase on CommonJS. The agent examples use top-level `await`, so I figured we'd need to migrate everything first.*

No migration is needed. Add the TypeScript Claude Agent SDK and tsx, which runs TypeScript files directly, to the existing project:

```bash
npm install @anthropic-ai/claude-agent-sdk
npm install --save-dev tsx
```

Because your project uses CommonJS, name the agent script `agent.mts` instead of `agent.ts`. The `.mts` extension makes tsx treat that file as an ES module, so top-level `await` works while the rest of the project stays as it is. Wherever the quickstart's steps for creating and running the agent say `agent.ts`, use `agent.mts` in its place.